An engineering manager, Adaeze, is tired of review reports that list problems without saying which matter most or what to do about them. She checks what the Opsera DevSecOps plugin, from the Claude plugin marketplace, returns. It provides four core analysis tools: architecture analysis, security scanning, compliance auditing and SQL security. According to its listing, each of the four produces detailed findings with severity ratings and actionable remediation steps. A severity rating tells Adaeze how serious a finding is, so she can order the work, and the remediation steps describe how to fix it. The four tools are started with `/architecture-analyze`, `/security-scan`, `/compliance-audit` and `/sql-security` respectively.